It is the last week of the month, and Priya, an accounts payable clerk at a catering firm, has a linen supplier on the phone asking about an invoice. She needs to find the bill and the vendor quickly.

Her company uses Light, a finance platform for spend, bills, cards and accounting. The Light connector in the Claude marketplace lets her put the request to Claude. Once it is connected, she can ask Claude to search bills and vendors and manage payables, meaning the amounts the company owes. Two of the connector's listed tools concern bills: `search_bills` and `get_bill_details`. Priya could write, "Find the bills from our linen supplier and show me the details." Claude works on her behalf, scoped to her Light account and her permissions.